The "Prompt engineering techniques" section belongs to the Claude Academy course "Building with the Claude API" and comes right after the section on prompt evaluation. It holds five lessons, titled Prompt engineering, Being clear and direct, Being specific, Structure with XML tags, and Providing examples. A quiz on prompt engineering techniques ends the section.